**I linked my accounts in Personal Finance and want my spending breakdown as something I can keep. What can Claude actually hand me in that chat?**

In a chat that uses your linked accounts in Personal Finance, Claude can make plain text files such as .csv, .md and .html. It can also show text and tables directly in the chat. For a spending breakdown, ask for a .csv if you want rows and columns, a .md or .html file for a written summary, or a table in the conversation if you only need to read it.

Stick to those formats, because once Claude has used your linked accounts in a chat, it may not be able to run code, produce Word, Excel, PowerPoint or PDF files, or publish an artifact.